**`oauth.clientSecret` in MDM and bootstrap configurations**

`oauth.clientSecret` holds the OAuth client secret inline in a `managedMcpServers` entry of a Claude Desktop configuration delivered by MDM or a bootstrap server. It accepts the secret of any identity provider, so it can replace a client secret helper script, the on-device script that prints the secret. The Enterprise Admin Console is stricter and stores a secret only for a Google **Desktop app** client. If a configuration file sets both a secret and a script, the script wins.